**What does an MCP Prompt look like in practice?**

*"Interactive template" is too abstract for me. Got concrete examples?*

Slash commands and menu options are the two examples that the Model Context Protocol (MCP) specification, version 2026-07-28, gives for Prompts. A Prompt is a pre-defined template or set of instructions, provided by an MCP server, that guides an interaction with a language model. Both examples show why Prompts are classed as user-controlled: someone types the slash command or picks the menu entry, and that choice invokes the template. For contrast, the examples for Resources (application-controlled) are file contents and git history, and those for Tools (model-controlled) are API POST requests and file writing.